The coverage of Enterprise Frontier Safeguards (EFS), the beta Zero Data Retention offering for Claude, is Messages API requests made in a workspace configured for EFS, whichever model they call. Data that Claude Platform features store for their own use is outside that coverage. Examples are code execution containers, Files API uploads, Batch API results, and Claude Managed Agents sessions. The exclusion holds even when a feature stores the data within a Messages API request.